**`deny_reason` in Inference hooks**

`deny_reason` is a field of the verdict body that an AI security server, the HTTPS service Anthropic calls for each governed request, returns under Inference hooks (Claude Enterprise organizations only). It holds a string or null and is limited to 500 characters, with longer values truncated. When `action` is `deny`, the end user sees this text. On a file frame, the request sent for a file check, the text might not reach them. When `action` is `allow`, the field is ignored.

```json
{
  "action": "deny",
  "deny_reason": "Your organization's policy does not allow this request."
}
```